The page platform.claude.com/settings/identity works as a check for a company that has both a Claude Console organization and a Claude Team or Enterprise plan. If the page is accessible, that indicates the Console organization is already linked to the parent organization (the entity storing shared single sign-on, or SSO, settings) and SSO is already configured. If the page isn't accessible, an Owner on the Team or Enterprise plan can initiate a merge, which links the Console organization to their parent organization and its existing SSO configuration.